Lena, a release manager, opens the automated pull request that updates her marketplace's plugin versions and sees that the usual pull request checks never started. Her first thought is that something is misconfigured.

Nothing is. The pull request came from `bump-plugin-shas`, a GitHub Action in the anthropics/claude-plugins-community repository that refreshes pinned commit SHAs for external plugins. Pull requests opened with GitHub's default `GITHUB_TOKEN` do not trigger `on: pull_request` workflows, because of GitHub's recursion guard. One workaround would be a GitHub App. The action avoids that and instead runs the validation inline, before it opens the pull request: it clones each stale plugin at its new SHA and runs `claude plugin validate`. The bump workflow run itself is therefore the CI evidence, and Lena can reach it through the link in the pull request body.